**Q: My lead told me the Cyber Verification Program is the one and only door to Claude Mythos 5. True?**

Not quite. The Cyber Verification Program is one of Anthropic's verification programs, given as an example and not as the sole route. The rule for Claude Mythos 5 is that an organization requests access by applying to whichever Anthropic verification program covers its use case.

Your lead is right that verification can't be skipped: an organization that hasn't been verified cannot use Claude Mythos 5. Start by identifying what your organization intends to do with the model, then apply to the program that matches that work. Details of the Cyber Verification Program are at https://support.claude.com/articles/14604842.